**The keep-recent-turns pattern**

The keep-recent-turns pattern for threshold compaction (Claude API, beta) rebuilds the history after a paused compaction. An assistant message holding only `compaction_block`, the summary block from the response, comes first. After it come `preserved_messages`, taken from `messages[-3:]` (the previous exchange and the current user message) with thinking blocks removed. A second request produces the actual reply.

```python
messages_after_compaction = [
    {"role": "assistant", "content": [compaction_block]}
] + preserved_messages
messages.clear()
messages.extend(messages_after_compaction)

response = client.beta.messages.create(
    betas=["compact-2026-01-12"],
    model="claude-opus-5-6",
    max_tokens=16000,
    messages=messages,
    context_management={"edits": [{"type": "compact_20260112"}]},
)
```